**Learning which `thinking.type` values a Claude model accepts**

Before setting `thinking.type` on a request, a developer can check which values the model accepts. The Claude Models API reports this key by key, and one key's value should not be inferred from another's. A model may, for instance, show true for `disabled` and false for `enabled` at the same time. The object that carries these separate answers is `ThinkingTypes`.

```
adaptive: CapabilitySupport
between_tools: CapabilitySupport
disabled: CapabilitySupport
enabled: CapabilitySupport
```